**Review comments on a draft onboarding guide for linked cloud accounts**

A platform engineer wrote a short guide for teammates who link AWS accounts and Google Cloud projects in Anthropic's Verification Portal (portal.anthropic.com). Her reviewer flagged four sentences.

> "Our recipe app costs nothing, so answer Internal use."

Price doesn't decide the answer. People outside the company use the recipe app, which makes it **Customer use**. That label covers any product or service used by people outside your business, including a free one, and including one whose end users never get to prompt the model.

> "If you pick the wrong use, edit it in the portal later."

Please remove this. For an AWS account or a Google Cloud project, the portal can ask whether the account serves **Internal use** or **Customer use**, and a later change needs Anthropic support. The answer also affects access, because some access levels work only with **Internal use**.

> "Find the Google Cloud project in the list by the ID you typed."

Readers who follow this won't spot it. The link form takes the project ID, but the portal's listing shows the project under its project number. Tell readers to have both values at hand.

> "Deleting Anthropic's verification access disconnects the account."

It doesn't. Verification access is the access that a cloud admin grants during setup, such as the `AnthropicVerification` role in AWS. You can take it away whenever you choose, with the instructions under **How to revoke** on the account's page, and the account remains linked afterward. Add the consequence too: an AWS account or a Google Cloud project can't be refreshed until the access is granted again.